**Q: Why did Sentry pick Claude Managed Agents, in Sentry's own words?**

Indragie Karunaratne, Sentry's Senior Director of Engineering, AI/ML, said: “We chose Claude Managed Agents because it gives us a secure, fully managed agent runtime, allowing us to focus our efforts on building a seamless developer experience around the handoff.” The handoff in that quote is the step where Seer, Sentry's AI debugging agent, passes its diagnosis to a coding agent that writes the fix. Anthropic's case study on Sentry describes this handoff as what differentiated Sentry's product, and says Managed Agents let the team focus on it rather than on building generic agent infrastructure.